**Why Claude knows a project's notes outside that project**

A user of Claude Desktop on third-party (3P) may see Claude draw on a project's notes in an unrelated chat or scheduled task, or draw on the user's own notes while working inside a project. Starting with version 20.10192.0, this is the default: projects share memory with chats and tasks outside them. Claude only reads the notes on the other side and never edits them. The sharing doesn't reach a project chat or, in Claude for Government, a project's Chat conversations, where only the project's memory is read.